**Avoiding unexpected prompts or denials in Claude Code from February 16, 2027**

Starting February 16, 2027, an action that auto mode would normally check in Claude Code can instead produce a permission prompt or be denied. This can happen when Claude Code is older than v2.1.345 or when the session isn't using server-side classifier review, in which the server checks the actions sent for review. To keep auto mode working past that date, move to v2.1.345 or later and confirm that server-side classifier review applies to your sessions.